A developer who wants to extend Claude's abilities while coding, or to tailor a development workflow to a particular set of tools, can do so by connecting MCP servers to Claude Code. This works because the client side of the Model Context Protocol (MCP) is already part of the product. The built-in MCP client in Claude Code makes the connection to each server that the developer adds.